**The `commands` field in a Claude Code plugin manifest**

The `commands` field of `.claude-plugin/plugin.json`, the manifest file of a Claude Code plugin, names additional directories or files that hold command definitions. It accepts either a single string or an array of strings, and its default is `["./commands"]`. Whatever it lists is added to the default `commands/` directory, which is not replaced.

```json
{
  "commands": [
    "./commands",
    "./admin-commands",
    "./experimental-commands"
  ]
}
```

The plugin-dev manifest reference gives three uses for the field: organizing commands by category, separating stable from experimental commands, and loading commands from shared locations.